A tenfold rise in processed tasks over the previous year came as customers built Claude-based workflows for their own businesses. The figure measures use by Zapier's customers, and it belongs to the Anthropic integration on Zapier. Anthropic reported it in its case study on Zapier and Claude Enterprise, alongside its account of how Zapier's own teams use Claude.